**Three requirements, three answers: a decision guide for Python and TypeScript teams on AWS**

Match the team's strongest requirement to an entry below.

**"New features should reach us quickly, and the bill should come through AWS."** Look at Claude Platform on AWS. Anthropic operates it, charges go through AWS Marketplace, and feature access is typically same-day. It is an alternative to Amazon Bedrock's `bedrock-runtime` endpoint, which serves Claude through the `InvokeModel` and `Converse` APIs.

**"We are staying on Bedrock and prefer Anthropic's client library."** Anthropic's client SDKs work with Bedrock, though a call made there is slightly different from one made directly to the Claude API. The model number decides which SDK release to install. The latest SDK sends API version `2026-10-21` by default, and Claude models numbered 4.6 or lower can reject it on Bedrock with a 400 error. For those models, install the last major version that predates it:

```bash
# Python
pip install -U "anthropic[bedrock]<2"

# TypeScript
npm install @anthropic-ai/bedrock-sdk@0
```

A team already calling those models should hold and pin whatever SDK version it runs today.

**"We are staying on Bedrock and our code already uses AWS libraries."** An AWS SDK can call Claude directly. For Python, that library is Boto3:

```bash
pip install "boto3>=1.28.59"
```

With this route, the developer supplies `anthropic_version` as a field in the body of each `InvokeModel` request. Since the value comes from the application's own code, the Anthropic SDK's move to `2026-10-21` as its default has no effect on these calls, whichever AWS SDK makes them.